An evaluation harness at a recruiting-software company scores candidate Claude models on accuracy, speed, and cost for a job-description writer. The organization has legacy zero data retention (Legacy ZDR), and the developer treats retention as identical for every row of the comparison.

The comparison is missing a column. Some models are designated Covered Models, and these require 30-day data retention unless the organization qualifies to use them with zero data retention. Covered Models appear among the things that Legacy ZDR does not cover, and the Legacy ZDR rule is stated model by model in Anthropic's model-specific data retention requirements. Before picking a winner, the developer checks whether each candidate is a Covered Model, reads the rule for that model, and finds out whether the company qualifies to use it with zero data retention.